`multiagent_20261001` is the `type` value of the `multiagent` setting in Claude Managed Agents (beta), which coordinates multiple agents, subagents or threads. The setting goes on the agent:

```
multiagent: {type: "multiagent_20261001", subagents: {...}, workflows: {type: "enabled"}}
```

Pair it with a line in the system prompt that covers workflow runs by saying when to start one. Sessions for such an agent use session threads, and tool confirmations are cross-posted.